More partners and more countries, to be added in the months following the announcement, were Anthropic's stated next step for letting businesses buy Claude through local resellers. The starting point for that expansion was two countries, Japan and Korea, and nine initial partners. The plan applied to the reseller program for the Claude Partner Network.